Among the tools shown for the Check server in the Claude marketplace are four that deal with taxes:

```
bulk_get_employee_tax_param_settings
bulk_update_employee_tax_param_settings
bulk_update_exemptible_taxes
create_company_tax_elections
```

Three of these names begin with `bulk_`, and one begins with `create_`. The server connects Claude to the Check Payroll API, and tax parameters and filings are among the things its listing says it manages.